Managed Agents has narrower OpenTelemetry coverage than the Messages API. Tracing of Managed Agents sessions is listed for just three platforms, namely the Claude API, Claude Platform on AWS and Claude Models on Google Cloud (Anthropic managed), and on those three it covers all models. The remaining four supported platforms list Messages API tracing only: Amazon Bedrock, Amazon Bedrock (bedrock-runtime), Claude Models on Google Cloud (Google managed) and Microsoft Foundry.